# How to handle settings from a mod under sec-default

This guide is for authors of mods, the Claude Code plugins built on function hooks, whose users work where the sec-default mod is seated. It covers a person's mod, meaning one in the user tier.

**To read settings**, call `$.settings.read`. Any other settings event a plugin raises passes only when a person caused it.

**Do not write a settings file.** The protected files are a person's, a project's and the local settings file, plus `keybindings.json`, which is held as the user file is. sec-default blocks these routes:

- writing one by `$.fs.write` or by the mod's own Write or Edit;
- removing, moving or replacing one, a folder that holds one, or any link while one is reached by a link;
- running a process, command or script call that names one.

Two exceptions apply: an allowed command under way, and the user file under the option `allowModsToWriteUserSettings`.

**Stay out of organization property.** Where managed settings list a mod, a person's mod is refused a write in that mod's folder. A mod's file changes to an organization's saved settings are refused as well.

**Expect caution with unclear paths.** sec-default looks at where a path leads, and where that look tells nothing, the write counts as matched, unless the folder's list shows no link of that name.

**Know how far a failure reaches.** A failure in the check refuses only what matched. When nothing matched, no policy is read, with one exception: a write where a mod is listed.